An e-commerce owner's team does most of its chatting in ChatGPT rather than claude.ai. Before committing to a competitor-ad research tool, she asks whether it can be reached from the assistant her staff already use.

The quickdesign skill's MCP reference, kept in the anthropics/claude-plugins-community repository, answers that question directly. Among the user remarks it lists is "Can I do this from ChatGPT?", and its reply is that MCP works there too, noting that most MCP-aware clients support OAuth. QuickDesign's MCP path is a Remote HTTP MCP server at `https://app.quickdesign.io/api/mcp` that uses OAuth for sign-in and requires no locally installed binary. The skill counts this question as one of the signs that the MCP path, rather than the `quickdesign` command-line tool, is likely the right pointer. The reference says "most" clients support OAuth, not all.